**Bullet points where one line of text belongs**

Noor teaches cooking classes and built a plugin with a meal-planning skill. She described the skill in three bullet points at the top of its `SKILL.md`, and the Claude plugin directory's checks blocked the plugin.

That top part is the front matter, a block of YAML fields. Every skill, command, and agent file in a directory plugin needs valid YAML front matter with `description` as a single text value. Her bullets made it a list. The corrected field looks like this:

```yaml
---
description: Plans a week of meals and writes a shopping list.
---
```

The results differ by problem. Front matter that doesn't parse, or a `description` that isn't text, blocks the plugin. A file with no front matter, or with no `description`, gets only a warning.